The night before a partners' meeting, an associate at a venture fund is asked how the fund is doing and how one of its companies looks financially. The numbers sit in Carta, and he would like to question them in conversation rather than assemble them by hand.

Carta's integration for Claude, available on the Claude marketplace, has capabilities aimed at investors. The listing says investors can access four kinds of information instantly: investment metrics, fund performance, accounting data and company financials. For the first question he would draw on fund performance and investment metrics, and for the second on company financials. He starts from claude.com/marketplace/plugins/carta and selects "Add to Claude." The listing presents these investor capabilities separately from those for cap table customers and for Carta Law clients.